# How to Show Reviewers an `ant apply` Plan on Pull Requests

A plan is the list of creates and updates that `ant apply` (`ant` CLI 1.30.0 or later) intends to make to Claude API resources declared as files. Anthropic's example GitHub Actions workflow, `.github/workflows/ant-apply.yml`, applies on pushes to `main` and has no pull request plan, so that part is yours to add.

**1. Use the preview command.**

```bash
ant apply --dry-run .
```

It prints the plan and exits. No resource changes, and `claude-lock.json`, the lockfile holding resource IDs, is not written.

**2. Pick a mode explicitly.** A CI job has no terminal to answer the approval prompt. If you run `ant apply` there with neither `--yes` nor `--dry-run`, it prints the plan and then halts with this message:

```text
cannot ask for confirmation without a terminal; re-run with --yes to apply, or --dry-run to see the plan only
```

Of the two options the message offers, `--dry-run` belongs on pull requests. `--yes` applies for real without asking, and its place is the job on the default branch after merge.

**3. Add detail when reviewers want it.** `--verbose`, short form `-v`, makes the plan include unchanged resources and full field values:

```bash
ant apply --dry-run -v .
```

**4. Tell reviewers to read the output.** A dry run is informational. Its exit code is 0 even when the plan is blocked, for example after someone edited an agent in the Claude Console. A green check therefore doesn't show that the plan can be applied. A blocked plan ends with `This plan cannot be applied:` followed by the reason, and reviewers should look for that line in the log.